**Q: When I create a dream from C#, can I control whether it changes my existing memory store or makes a separate one?**

Yes, through `output_behavior` on dream creation. It chooses between two results: creating a new memory store, or updating the input store in place. Choose the new store when you want the output kept separate, and the in-place update when you want the store you supplied to be changed.

Check your version of the Anthropic C# SDK first. Support for dreaming arrived in 12.36.0 (2026-07-16), but `output_behavior` was added later, in 12.41.0 (2026-08-19). Versions 12.36.0 through 12.40.0 support dreaming without that option.